When an investment memo from Claude's default model is not good enough, the first fix is more effort, and a more capable model comes second, after the higher setting has also disappointed. When speed matters more, as with brainstorming or simple formatting, the first move is less effort, followed by a less capable model if the answers are still too slow. In both directions the effort level is adjusted before the model, using the model menu beside Claude's send button.